Cache reads at $1 per million tokens, four times the $0.25 charged on Claude Fable 5.1, mark the older pair in the Fable and Mythos lines. Otherwise the two sit in the same tier as Claude Fable 5.1, with equal limits and the same $10 / $50 per-token rates. They are Claude Fable 5 and the verified-access Claude Mythos 5, still reachable as `claude-fable-5` and `claude-mythos-5`, though `claude-fable-5-2` is the better pick for anything new.